A network engineer asked to prepare a Kubernetes cluster or a Linux host for an MCP tunnel in Claude Enterprise has three things to check. The first is the set of hostnames, the second is the ports, and the third is the settings for a forward proxy. Those deployments use Helm on Kubernetes and Docker Compose on a Linux host. The three items together are the tunnel's Network requirements.